Court opinions gathered for a research assistant built on Claude can be embedded with a model optimized for legal retrieval and RAG (retrieval-augmented generation). Plan for two constraints. The context length stops at 16,000 tokens, while every other Voyage AI text embedding model reaches 32,000, and vectors come in 1024 dimensions with no other size offered. These figures describe `voyage-law-2`, a previous-generation model from the third-party provider Voyage AI by MongoDB.